An analyst preparing for a 7am morning meeting needs a short note on what happened overnight, which trade ideas are worth raising and which events matter for the stocks under coverage. Anthropic's anthropics/financial-services repository on GitHub includes a skill for drafting that note in a tight, opinionated and actionable style. It is called morning-note, it belongs to the earnings-reviewer agent plugin, and its file is `plugins/agent-plugins/earnings-reviewer/skills/morning-note/SKILL.md`.